A data engineer at a university on Claude Enterprise, Rafael is designing a warehouse table with one row per plugin collection and needs to know which columns to create.

List Plugin Marketplaces in the Claude API (`GET /v1/organizations/plugin_marketplaces`) supplies the rows. Every plugin marketplace object in the response's `data` array has ten fields:

- `id`, `name` and `created_at` identify and date the marketplace.
- `owner` is the organization or the member it belongs to.
- `source` says where its Plugins come from.
- `default_installation_preference` is the organization-wide setting for Plugins without their own, and is null for personal marketplaces.
- `last_sync_ended_at`, `last_sync_read_sha` and `sync_status` describe repository synchronization and can be null.
- `type` is always `"plugin_marketplace"`.

Only Claude Enterprise organizations have the Plugins API. It is not available to Claude Platform (Claude Console) organizations or to organizations with HIPAA readiness enabled.